A front-end team is building a chat window for an agent that delegates tasks to subagents. Users complain that while a subagent works, the window shows nothing of what it is writing or thinking. The backend runs on the Claude Agent SDK for Python.

Version 0.2.140 added a boolean on `ClaudeAgentOptions` named `forward_subagent_text`. It forwards a subagent's text and thinking blocks as messages in the stream, so whatever consumes the stream can render the full nested transcript.

```python
options = ClaudeAgentOptions(forward_subagent_text=True)
```

With this set, the backend receives the subagent's content among the streamed messages and can pass it to the chat window. The option matches `forwardSubagentText` in the TypeScript SDK, so a teammate who has used that name on a TypeScript service will find the same behavior in Python.